**Four mistaken beliefs about Claude Managed Agents in Java, corrected**

These corrections concern the Managed Agents calls under `client.beta()` in the Anthropic Java SDK. An agent is a stored, versioned configuration, and a session is a run that references it.

**"Updating an agent overwrites it."** Every version of an agent is immutable. Changing something such as the system prompt causes a new version to be created, and the version that existed before is not edited.

**"The ID and the version both go on the params builder."** In the update pattern they are split. The agent ID is the first argument of `client.beta().agents().update(...)`, while the current version is set on the builder of `AgentUpdateParams`, imported from `com.anthropic.models.beta.agents`:

```java
client.beta().agents().update(agent.id(), AgentUpdateParams.builder()
    .version(agent.version())
    .system("You answer questions about our build scripts.")
    .build());
```

**"I can connect to the event stream after sending and still see everything."** A session's SSE (server-sent events) stream contains only events that happen once it is open. Open it first with `client.beta().sessions().events().streamStreaming(session.id())`, and send the user message second.

**"`archivedAt()` hands me the time directly."** On the object that archiving returns, `archivedAt()` is optional and is unwrapped to reach the value:

```java
var archived = client.beta().agents().archive(agent.id());
var when = archived.archivedAt().orElseThrow();
```